Telling automatic Security posture changes, such as an attestation that ended (`lapsed`), apart from other changes needs a test that survives new field values in the Compliance API Activity Feed. Matching on what `actor.service` contains is not that test. A rule in your SIEM (security information and event management system) should check the kind of actor, where `system_actor` marks an automatic change. The field that carries it is `actor.type`.